Because tool definitions sit at the very top of the fixed-order prompt that the Claude Messages API builds, altering or reordering one of them breaks the prompt cache. Anthropic's way to keep seldom-used tools available without disturbing the cache starts with declaring every tool at the outset. The rare ones are then kept out of the cached prefix and get appended into the conversation only once Claude finds them through tool search. The marker that gives a tool this treatment is:

```
defer_loading
```